A workflow framework for hashed and sealed experiments and a hook that runs ahead of tool calls are packaged together in one Claude marketplace plugin. The framework goes by the name "experiment", and the hook is of the PreToolUse kind, meaning it runs before a tool call. Both come with MethodSeal, the plugin for pre-registering a methodology and hash-sealing it.